An employment attorney advises a restaurant chain with locations in five states. She would like one side-by-side comparison showing how each state's courts approach the same question, and she hopes to get it in a single request.

The CoCounsel Legal plugin for Claude, which runs Westlaw Deep Research for CoCounsel Legal subscribers, has a limit that rules this out. A single research run can cover up to three U.S. jurisdictions, and comparisons across more than three jurisdictions are listed among the requests the plugin is not meant for.

A question naming, say, New York, New Jersey and Pennsylvania fits within one run and yields a fully cited report with links to Westlaw and Practical Law sources. A request to compare all five states goes beyond what the plugin is designed to do.